**Is every document type split the same way for citations?**

*I'm sending Claude a mix of formats with citations on. Does the API cut them all up identically?*

No, the document type decides it. Chunking is how the Claude API defines the smallest piece of a document that a citation can reference, and there are three cases:

- **PDF:** the API extracts the text, then chunks it into sentences. Images in the PDF can't be cited.
- **Plain text:** the API chunks the content into sentences.
- **Custom content:** the API takes the content blocks you supply as they are and does no further chunking.

PDFs and plain text therefore both end up as sentences, while custom content keeps your boundaries.